`agent_identity.direct.audiences` names the receivers that can get an agent token from a self-hosted Claude Managed Agents server. It has no default value. Each list entry has two fields: `audience`, a URL, and `urls`, the URL prefixes of the MCP servers that belong to that receiver. The setting is file only, so it goes in the server's YAML settings (`compose.config.yaml` for Docker Compose, or the Helm chart's `server.config` value on Kubernetes) and has no environment variable.